Windsor.ai for Social Media is a connector listed in the Claude marketplace. It analyzes and posts organic social content on seven platforms: Instagram, Facebook, TikTok, YouTube, LinkedIn, Threads and Google Business Profile. Beyond analysis and posting, it replies to comments and reviews, and it updates videos and listings. Its scope is organic content, so paid advertising is handled by other Windsor.ai connectors.